**The cloud environment of a Claude Code project**

The cloud environment supplies four things to cloud threads, the worker sessions that a Claude Code project runs in the cloud: network access, environment variables, network secrets, and installed tools. The default environment already reaches common package registries. Before creating a project, you need to check the environment only if the work requires other domains, a secret, or a tool that isn't preinstalled. Projects are in public beta on Pro, Max, Ultra, Team, and Enterprise plans.